**Q: We'd like one deploy: move from Claude Haiku 4.5 to Claude Sonnet 5.6 and ship revised instructions and tools with it. Any catch for ongoing chats?**

One deploy works, with a single exception. When migrating from Claude Haiku 4.5, Sonnet 5, Sonnet 4.6, Sonnet 4.5 or Sonnet 4, you can change the system prompt or tools as you switch to Claude Sonnet 5.6.

The exception is a conversation that already holds thinking blocks from a model with preserved thinking. There, also drop the blocks that fail the prefix check, which verifies that nothing before a returned thinking block changed. Send the `thinking-binding-controls-2026-08-01` beta header with this setting:

```json
"thinking": {
  "type": "adaptive",
  "block_binding": { "prefix_mismatch_behavior": "drop_block" }
}
```

Use it as a stopgap, since dropping blocks can raise output tokens.